The model-update skill in Anthropic's anthropics/financial-services repository carries a warning about share count among its important notes: "Share count matters — dilution from stock comp, converts, or buybacks can materially affect EPS". EPS is earnings per share, "stock comp" is stock compensation, and "converts" are convertible securities. The warning applies when a financial model is being updated with new data.